**Q: Users of our writing assistant keep re-explaining their tone and project background at the start of each conversation. We run on Claude Managed Agents. Which feature fixes that?**

A memory store, which is in public beta. By default, a Managed Agents session can't see anything the agent learned in earlier sessions, which is why your users repeat themselves. A memory store is a collection of small text documents that outlives any one session, and per-user preferences and project context are typical contents. Create a store, attach it to each new session through the session's `resources[]`, and the agent can read what was saved before and add to it. Keep passwords, API keys and tokens out of it, since memories are replayed verbatim into later sessions.